**Q: If we go with the Enterprise Admin Console for Claude Desktop on our own model provider, what do I actually push to laptops, and where do the settings sit?**

You deploy only the app. In this delivery model for Claude Desktop on third-party (3P), the standard app running in third-party inference mode, each user signs in with their work account and the app downloads that user's configuration. The settings live in the Enterprise Admin Console, which Anthropic hosts and your administrators edit in a browser. When different people need different values, you set permission policies per group of users. An MDM deployment would handle the same need with separate profiles per device group. Save a configuration in the console first, and have users install the app and sign in afterward.